Pipeline credentials for Claude Platform on AWS can be limited so that they manage workspaces and never receive the right to run a model. Leave out the inference actions, such as `CreateInference` and `CreateBatchInference`, and allow only the workspace verbs: create, get, list, update and archive. In the `aws-external-anthropic` namespace these are `CreateWorkspace`, `GetWorkspace`, `ListWorkspaces`, `UpdateWorkspace` and `ArchiveWorkspace`, granted with `Resource: "*"`. This combination is known as the provisioning automation policy.